**Case study: a baseline session and a variant session from one Claude Managed Agents agent**

A documentation team has one agent, the versioned definition created with `client.beta.agents.create()`, and wants to see how a terser system prompt affects reviews of the same GitHub repository. Two sessions are enough, both created with the TypeScript SDK.

```ts
const baseline = await client.beta.sessions.create({
  agent: { type: "agent", id: agent.id, version: agent.version },
  environment_id: environmentId,
  resources: sharedResources,
});

const variant = await client.beta.sessions.create({
  agent: {
    type: "agent_with_overrides",
    id: agent.id,
    version: agent.version,
    system: "Review documentation in three bullet points or fewer.",
  },
  environment_id: environmentId,
  resources: sharedResources,
});
```

**The baseline is pinned.** Writing `agent: agent.id` would have run whichever version is latest. The object with `type: "agent"` and a `version` fixes the session to the version that the team chose.

**The variant overrides one thing.** The `agent_with_overrides` form can substitute `model`, `system`, `tools`, `mcp_servers` or `skills`. Here only `system` differs. The substitution lasts for that session alone, so other sessions on the agent still use its own prompt. `version` is optional in this form; the team includes it so that both sessions start from the same definition.

**Both sessions get the same inputs.** `sharedResources` is the team's array for the optional `resources` field, which attaches files, GitHub repositories or memory stores to the session's container (the isolated workspace where tools execute) at startup. It lists the repository and a memory store.

**The mistake on the first attempt.** The team originally left the memory store out of the variant's `resources`, planning to attach it with `resources.add()`. Memory stores cannot be added that way, so the team created the variant session again with the store included from the start.